`tag_key_archived` is the error code that the Add Project Tag Value endpoint of the Claude Admin API returns, with HTTP status `400`, when the target project tag key has been archived. An archived key takes no new values. A project's value for that key is limited too: it can only be removed or sent back unchanged. The endpoint is in beta, like the rest of the Admin API for project tags, for eligible Claude Enterprise organizations.